Disk, web address or memory: wherever a file's content starts out, the Anthropic Java SDK uploads it in the same form. A local path becomes a stream with `Files.newInputStream(Paths.get("/path/to/file.pdf"))`. A URL becomes one with `URI.create("https://example.com/path/to/file").toURL().openStream()`, and a byte array with `new ByteArrayInputStream("content".getBytes())`. Each result is an `InputStream`, passed to `value(...)` on the builder of `MultipartField`, the SDK's class for file arguments.

```java
MultipartField.<InputStream>builder()
    .value(URI.create("https://example.com/path/to/file").toURL().openStream())
    .filename("document.pdf")
    .contentType("application/pdf")
    .build();
```